**"Some messages may be missing" in Claude Code on the web**

*I see this notice in a Remote Control session in the browser. I assume nothing loads until I click something, right?*

That assumption is mostly out of date. Claude Code 2.1.336, dated December 3, 2026, improved how Claude Code on the web handles sessions that show "Some messages may be missing". The page usually keeps trying to load those messages by itself, with no click from you. The improvement covered both cloud sessions and Remote Control sessions.

The word "usually" matters, because the automatic retrying isn't promised in every case. In most situations, though, you can leave the page open for a moment while it continues its attempts to load the messages.